**The `types[]` filter on List Events (Amazon Bedrock)**

`types[]` is an optional array query parameter of the beta List Events endpoint for Managed Agents sessions on Amazon Bedrock. It filters by event type, and its values match the `type` field on returned events. Omitting it returns every type.

```
GET /anthropic/v1/sessions/{session_id}/events?types[]=user.message&types[]=agent.tool_use
```

If the service does not support MCP elicitation, a request naming `agent.mcp_elicitation` or `user.mcp_elicitation_response` fails with a 400 error. Send it again without those types.